Five enums are listed for the Zoom Contact Center Android SDK in the partner-built Zoom plugin for Claude, hosted in anthropics/knowledge-work-plugins on GitHub. Only one of the five carries the `ZoomCC` prefix, and the plugin's Android Reference Map spells that one with two consecutive capital I letters before "nterfaceType". The complete list under the map's "Enums" heading reads:

```
ZoomCCIInterfaceType
ClientEvent
IMStatus
CCServerType
VideoPreviewOption
```